Two questions help a developer choose how to send user content to the Claude API for moderation. First, can the application do without a real-time decision? Second, is reducing cost a goal? A review site that screens the day's submissions overnight could answer yes to both. Instead of making a separate call for each review, it can place many reviews inside one prompt's context and have Claude determine which ones need moderation. This approach, several messages assessed together through one prompt, is called batch processing or batched moderation.